**I undid a Claude for M365 store swap on Windows. The user downloaded transcripts and signed out, so can I delete the folders I moved out?**

Delete them only after the user confirms they no longer need anything in them. Those folders hold a copy of the earlier store and the only copy of what the user created during the swap. That covers chats, skills, connector tokens and Claude's memory notes. In Outlook, it also covers the learned writing style, draft preferences and scratchpad.

A downloaded transcript isn't a backup of the memory notes or those Outlook items. Signing out doesn't delete anything in the moved folders either, so the contents are still there. Treat the folders as a secret for as long as you keep them.